**Q: In Python, what exactly is the test for "Claude won't resize this"? I want the precise condition.**

It is the inner `fits` function at the start of this helper:

```python
import math

def resized_size(width, height, max_edge, max_tokens):
    def fits(w, h):
        return (math.ceil(w / 28) * 28 <= max_edge and math.ceil(h / 28) * 28 <= max_edge
                and math.ceil(w / 28) * math.ceil(h / 28) <= max_tokens)
    if fits(width, height):
        return width, height
    ...  # otherwise search for the largest size that fits
```

Each side is rounded up to a multiple of 28 before comparison with the edge limit, and the visual-token count is checked last. Dimensions that pass come back unchanged. Whatever the helper returns is the size before Claude's padding. Pass `2576, 4784` for Claude 4.7 and later models and `1568, 1568` for all other models.